**Questions and answers: examining a patent application with IP Author**

*What can a user inspect about an application?*
IP Author, a plugin for Claude that handles patent search and analysis, lets users inspect five things: file wrappers, claims, citations, specifications and response arguments.

*Which tool names correspond to those five items?*
Five tools have names that line up with them: `application_filewrapper`, `application_claim_evolution`, `application_citations`, `application_spec` and `application_response_arguments`.

*Are there other tools with the same prefix?*
Yes, there are two more, `application_document_body` and `application_precedents`. Together they bring the number of tools beginning with `application_` to seven.

*Does the plugin do anything with examiners?*
Comparing examiners is one of the capabilities that IP Author's Claude marketplace listing names, separately from inspecting applications.

*Can research be taken out of the plugin?*
The listing says that users can prepare downloadable research artifacts. Among the listed tools is `bulk_download`, and two further tools are named for documents: `document_upload` and `document_status`.

*How far can the results be relied on?*
The listing sets the limit directly. Results count as research support and are "not legal opinions", and they should be reviewed by qualified counsel. That condition covers what a user learns from inspecting an application as well as the artifacts prepared for download.